**The "list recordings, then retrieve recording resources" workflow**

"List recordings, then retrieve recording resources" is one of the key workflows in the `zoom-mcp` skill of the partner-built Zoom plugin for Claude. It opens with `recordings_list`, called with `userId: "me"` and a `from`/`to` date range. A recording target is then chosen from the output, and `get_recording_resource` is called with `meetingId` set to the meeting UUID or the recording ID.

```text
recordings_list
  userId: "me"
  from: "2026-03-01"
  to: "2026-03-06"
→ choose a recording target
→ get_recording_resource  meetingId: "MEETING_UUID_OR_RECORDING_ID"
```